"What would it cost to repaint the front of my bakery?" Anneke has put off the job for months because she doesn't want to spend her mornings phoning painters and explaining the same project each time.

Requesting a quote is one of the things the Yelp plugin for Claude supports. The plugin, which helps people find and connect with nearby businesses, offers quote requests for service professionals, and a painter falls into that group. The request has two parts. Anneke first chooses a service, and she then answers project questions. Before that, she can search for painters through the plugin and view results powered by Yelp, which the plugin's listing says include ratings, reviews and service professional response times.